**An auth model to avoid when building a Zoom Team Chat chatbot**

Developers who add chatbot features to Zoom Team Chat have to pick an auth model, and the Zoom plugin's team-chat skill (from the partner-built Claude plugin for Zoom integrations) warns that one choice does not suit the job. While the skill pairs the bot-level Chatbot API with client credentials, the option that it calls "not a fit" for chatbot features is Server-to-Server OAuth.